The Shortcut plugin's Claude marketplace listing names nine tools that begin with `create_`:

```
create_doc
create_epic
create_epic_comment
create_iteration
create_label
create_story
create_story_checklist_item
create_story_comment
create_story_link
```

Four of these concern stories: the story itself, a checklist item, a comment and a link. Two concern epics, namely the epic and a comment on it. The other three are named for docs, iterations and labels.